Marisol runs a small immunology lab and has watched colleagues get real work done with AI, while her own attempts have been scattered: a question here, a pasted paragraph there. She wants an organized way to learn, and she has roughly one free afternoon to spend on it.

Claude Academy offers a course that fits this budget of time: AI Fluency for Scientists, currently in beta. It is a structured program that teaches how to approach one's work in an AI-fluent way. The course contains 40 lessons and takes about 3 hours in total, so Marisol can finish it in that afternoon. She should know one thing before she lists it on her training record: the course does not award a completion badge.